**Let Claude try** is the Claude Desktop option that permits Claude to attempt a CAPTCHA or other human check in the built-in browser. The permission is narrow: it covers one check on one site, for up to three minutes. The option isn't available on every site or in every task. On Team and Enterprise plans, an owner has to allow **Let Claude try** before members can use it.